Marcus, the Owner of a marketing agency's organization, has typed in his role ARN and hosts, yet the button that finishes the AWS setup stays grayed out.

In Claude Tag's **Connect an AWS role** dialog, **Connect role** remains disabled until he selects the checkbox labeled **The role's trust policy requires the subject prefix shown above**. The subject (`sub`) is the token value naming the organization and agent, and it is the only thing that limits the role to his organization, because all organizations share one issuer and audience.

He should select the box only if the role's trust policy pins `sub` to one or more full subjects under his **Subject prefix**, or to that prefix followed by `*` under `StringLike`:

```json
"StringLike": {
  "identity.anthropic.com/agents:sub": "wimse://identity.anthropic.com/org/org_01Hx7rQkPzT9sN3mVbJw2eYd/agent/*"
}
```

The organization ID shown is an example; his own replaces it.